Marcus runs IT support for a small agency. A developer reports that a claude.ai connector works in Claude Code for fetching records, yet the packaged workflows she expected from it never show up.

Those workflows are MCP skills, skills served through the Model Context Protocol (MCP), and the symptom is a connector with tools but no skills. Marcus should look at the Claude Code version first. On a version before v2.1.347, a claude.ai connector can show tools but no skills, and the fix is to update to Claude Code v2.1.347 or later from the latest release channel.

If the version isn't the explanation, and a connector or server still shows tools without skills, Marcus should ask its provider whether it serves skills to Claude Code. Anthropic keeps skills off for some connectors, so updating won't bring skills to every one.